**Q: What's the actual difference between `xhigh` and `max` for Claude's effort setting? They both sound like "try very hard."**

They target different situations. `xhigh` extends capability for long-horizon work: think agentic and coding tasks that run for more than 30 minutes with token budgets in the millions. `max` is the absolute ceiling of capability, and the only thing restraining its token spending is the output token limit. It is meant for tasks that call for the deepest possible reasoning and the most thorough analysis. Both are values of the effort parameter (`output_config.effort` in the Messages API), which controls how many tokens Claude spends. Claude 4.7 and later models support both levels.